`create(&params)`, the form of `client.messages().create()` that takes a reference, is used for conversations in the Anthropic Rust SDK (beta). After the first call to the Claude API, `params` is extended with `add_message()` twice, once for Claude's reply and once for the user's next turn, and then sent again:

```rust
let reply = client.messages().create(&params).await?;
let params = params
    .add_message(reply)
    .add_message(MessageParam::user("Tell me more."));
let reply = client.messages().create(&params).await?;
```